**Isn't the `meta-ads` piece of Meta Ads by Markifact only for pulling reports?**

No, reports are one use among several. In the Meta Ads by Markifact plugin for Claude, the `meta-ads` component is for working with Meta Ads, meaning Facebook and Instagram ads, through Markifact. Besides Meta Ads reports, its listed uses include account audits, creative fatigue reviews and wasted spend reviews. It also covers audiences, lead forms and changes to campaigns, so it handles edits as well as analysis. An advertiser could turn to it to audit an account, review where spend is being wasted, and then change a campaign. The plugin's listing says that every change waits for the user's approval.